An automation consultant built a Claude Code setup on his Ultra subscription that relies on events from an MCP server. He handed it to a client whose staff sign in through a claude.ai Team organization, and that part of the setup doesn't work for them. The client's admin searched for a setting to switch on and found none.

The setup depends on MCP events, a Claude Code feature that is available only on the Pro, Max, and Ultra plans. On Team and Enterprise it is not available. That differs from Channels and Skills from MCP servers, which are Admin-enabled on those two plans, meaning off until an organization admin turns them on. MCP events has no such status, so anyone who needs it has to sign in with a claude.ai account on Pro, Max, or Ultra.